# Troubleshooting Vendor Risk Reviews in Claude Cowork

**The Operations plugin can't be added.**
If your admin manages plugins, this one may not be available to you yet. Skip it and continue. The plugin supplies operations skills as a starting point, but a vendor review prompt works without it.

**Claude isn't using one of your tools.**
Each tool needs its own connector. Add one for every system Claude should work with, such as Google Drive or Microsoft 365, and check the permissions and access, which you control.

**The contracts weren't compared with the signed versions.**
Matching a vendor's MSA (master services agreement) and DPA (data processing agreement) to the signed record is what the optional Ironclad connector enables. Connect Ironclad if that is where your executed contracts live.

**The memo doesn't read like your team's memos.**
Drop an example you like into the working folder, the folder Claude reads from and writes to. Claude matches the example's structure and voice.

**You can't tell which findings need checking first.**
Add "flag anything you're not confident about" to the prompt. The flags mark where to begin your review of the draft.

**A scheduled review didn't reach your files.**
A scheduled task that uses a folder on your computer needs that computer on and awake, with the Claude desktop app open. For a task that runs a custom skill such as `/vendor-risk` on new risk-review folders each weekday at 9am, also confirm that Claude has access to the whole Vendors folder, so it can see every vendor you add.